A brand protection manager at a furniture company has found her catalog photos on a small web host she has never dealt with. She doesn't know whom to address or how to lay out the letter.

The takedown skill in the ip-legal plugin of `anthropics/claude-for-legal` gives a DMCA takedown notice this structure:

- A sender address block and date.
- The recipient.
- The subject line "Re: Notice of Copyright Infringement pursuant to 17 U.S.C. §512(c)".
- The six statutory elements from §512(c)(3)(A), numbered or clearly set apart.
- A signature line.

The recipient is the service provider's designated DMCA agent. To find that agent, the skill points to the Copyright Office's DMCA Designated Agent Directory at `https://www.copyright.gov/dmca-directory/`. She gets a draft in this layout by running the skill's send mode, `/ip-legal:takedown --send`.